**Compliance API coverage of Claude Cowork**

The Compliance API captures Claude Cowork sessions, which makes it one of the monitoring options described for organizations using Cowork on Team and Enterprise plans. Its coverage spans three surfaces: sessions run via Claude, sessions run via Claude Desktop, and sessions run via Claude Mobile. A Cowork session started on any of the three is captured.